A line ending in `isn't installed here` on the `/plugin` **Errors** tab in Claude Code can appear when a repository enables a plugin that the contributor hasn't installed yet. The fix, once the plugin's marketplace is registered, is for each contributor to run this command:

```bash
claude plugin install <name>@<marketplace> --scope project
```

Contributors can skip it when the plugin is listed with a relative-path `source` in a local `directory` or `file` marketplace. Otherwise the step is required, because a repository's `.claude/settings.json` performs no installation through `enabledPlugins`.